**`tools[]` edits and earlier thinking blocks**

`tools[]` is the Messages API array that declares the tools Claude can call. Modifying one of its entries after a conversation has begun has two effects: the prompt cache starts over, and the thinking blocks from earlier turns become invalid. On Claude Opus 5.6, Claude Sonnet 5.6, Claude Fable 5.2 and Claude Mythos 5.2, a request that sends those blocks back gets a 400, on every account. Other models that run the same check may also reject them.